**Q: Is Claude Managed Agents generally available? A teammate said there's no special header anymore.**

Your teammate is mistaken: Claude Managed Agents is in beta, and each request to a Managed Agents endpoint needs a beta header. The value is `managed-agents-2026-04-01`. In a raw HTTP request, send it like this:

```http
anthropic-beta: managed-agents-2026-04-01
```

The confusion may come from tooling, because the SDK and the `ant` CLI add this header for you, so someone using those might never have typed it. One exception applies: when the documentation for a specific feature you are calling gives different header instructions, those instructions take precedence.